`⚠️ RULE STATUS UNVERIFIED` is the banner that the policy-redraft skill in Anthropic's claude-for-legal regulatory-legal plugin tells Claude to emit when it cannot verify that a rule is in force. It sits above the memo's work-product header. The banner warns that final rules are frequently stayed, enjoined, delayed or rescinded after publication, and says not to apply the redraft until the rule's status is confirmed at the Federal Register docket or with outside counsel. Alongside it, every effective or compliance date in the redraft is tagged `[effective date per published rule — status unverified]`.